Getting a search advertising budget to land where the advertiser wants it calls for pacing spend, and one Claude marketplace listing says its plugin does that. The same listing claims management of bids and bid strategies, along with moving money toward whatever is converting. These claims describe Adspirer Search Ads, a paid search agent for Google Ads and Microsoft Advertising (Bing Ads).